Each morning, Dae-jung copies open bugs from his team's issue tracker into a Claude chat, asks for help sorting them, and then retypes the results into the tracker by hand. He is a QA engineer and would like to stop acting as the courier.

An MCP connector fits this job. It connects Claude to an external service, such as files, a calendar, an issue tracker, or an internal API. The link works in both directions: Claude can read from the service and also act in it, which covers both halves of his copying.

Technically, each connector is a connection to an MCP server, which the service runs so that Claude can reach it. Dae-jung adds the connector in claude.ai or the Claude desktop app from **Customize** in the sidebar, or **Plugins** if the sidebar shows that instead.